The advisor pattern on the Claude Platform has an executor model do a task and consult a second model, the advisor, along the way. Its latency cost is those consultations. On Anthropic's internal agentic-coding benchmark, where Claude Fable 5.1 served as the advisor, they came to about one or two extra frontier-model calls per task. Each call sat on the task's critical path, so it counted toward the time to finish.